Agent Proxy is the network layer between a Claude Tag session sandbox and external hosts. In an Anthropic-hosted environment, it checks each outbound request against admin rules and produces one of three outcomes. A rule match attaches the credential at the boundary and lets the request proceed. An allowlist-only match, which comes from an allowed domain or from the environment's network access setting, sends the request without credentials. No match blocks the request, leaving the host unreachable. GitHub API requests and git operations do not pass through Agent Proxy.